**New to this. Claude wrote something in my project chat while I was at lunch and I hadn't sent a message. Why would Claude Desktop on third-party (3P) do that?**

You saw an automatic turn. Claude Desktop starts a turn in the project chat by itself in two cases: when a thread (a task that Claude started for a piece of the project's work) ends, and when a reminder that you set on a thread comes due.

The project chat's permission mode decides whether Claude asks you before it starts another thread in that turn. In **Auto**, the safety classifier decides. From Claude Desktop 20.12914.0, **Manual** and **Accept edits** also start threads without asking unless `autoModeEnabled` is `false`. Each thread still asks for approvals as its own mode says.